A florist-ordering platform sends a "your shop assistant is set up" email each time it hears that a memory store was created for its Claude Managed Agents. The handler looks for the matching signup record, and occasionally there is none, which crashes the email job.

The `memory_store.created` webhook has two possible origins. It fires when you create a memory store, and it also fires when an Anthropic-operated process clones one of your stores. A handler that assumes every such event follows its own create call will sometimes meet an ID it never recorded.

Save the store's ID when the app creates it, and send the welcome email only for IDs on that list. For an unfamiliar ID, fetch the store to see its current state, log it, and still return a 2xx status to acknowledge the delivery.